A subtitle-generation service loads several Anthropic secrets at startup, and its developer wants the audit-log worker to refuse the wrong one immediately instead of failing mid-run. The start of each key string is enough to tell.

The worker calls the Compliance API, served under `/v1/compliance/*`, and two key types work there: a Compliance Access Key (`sk-ant-api01-...`) and an Admin API key (`sk-ant-admin01-...`). A regular Claude API key (`sk-ant-api03-...`) authenticates calls to Claude models on the Claude API, so it belongs to the subtitle code only. A startup check in plain Python:

```python
def usable_for_compliance_api(key: str) -> bool:
    return key.startswith(("sk-ant-api01-", "sk-ant-admin01-"))
```

The check doesn't apply on Claude Platform on AWS or on Claude Models on Google Cloud (Anthropic managed), where the platform's credentials are used instead of a key.